**Q: I committed our `Read` deny rules to `.claude/settings.json` at the repo root. That covers the whole team wherever they start, right, same as CLAUDE.md?**

Only for sessions started at the root. Committing `Read` deny rules (the `permissions.deny` entries that block Claude from opening files) to `.claude/settings.json` is the right way to share them with everyone working in the repository. However, Claude Code does not inherit that file from parent directories the way it does CLAUDE.md files.

Place the file according to where people launch Claude. If they start at the repository root, the root `.claude/settings.json` is correct. If they start from subdirectories, commit the rules in each package's own `.claude/` folder, for example `packages/api/.claude/settings.json`.